A mobile-game studio has an agent review code before each release. Reviews keep landing on the repository's default branch, so the prompt now begins by asking the agent to switch branches itself.

Claude Managed Agents (beta) lets the session request pick the revision. A CreateSession body can list a `github_repository` resource, a repo mounted into the session, and that resource has a `checkout` field. It accepts `{type: "branch", name: "..."}` or `{type: "commit", sha: "..."}`. When `checkout` is omitted, the repository's default branch is used, which explains what the studio saw.

```json
"resources": [
  {
    "type": "github_repository",
    "url": "https://github.com/owner/repo",
    "authorization_token": "ghp_...",
    "checkout": { "type": "branch", "name": "release" }
  }
]
```

To review one exact revision, the studio swaps in the commit form and supplies its `sha`. Both `url` and `authorization_token` are required on this resource.